Lucia owns a food truck and wants her Square sales and the weather wherever she's parked on her home screen. Custom widgets in Claude for Android (in beta on Pro, Max, and Ultra) have limits that affect both wishes. A widget can't use her location, so she tells Claude the city instead. It can't use Square either.

Also unavailable are Zapier, Amazon Selling Partner, Claude Docs, Claude Data, the connector that starts Claude Code sessions, and sites that need a key. Google Sheets does work. Most apps for finance, health, or fitness are excluded as well, although that kind of information can still reach a widget through a connector she adds herself, a website, an email, or text that she types or shares.